**Limiting a Managed Agents agent to search and fetch**

To give an agent web search and page fetching and nothing else, disable the whole toolset by default and re-enable two tools by name. In the Managed Agents beta API (Python SDK), that means an `agent_toolset_20260401` entry whose `default_config` is off:

```python
tools=[{
    "type": "agent_toolset_20260401",
    "default_config": {"enabled": False},
    "configs": [
        {"name": "web_search", "enabled": True},
        {"name": "web_fetch", "enabled": True},
    ],
}]
```

The Claude Cookbook orchestrator-pattern notebook of July 2, 2026 passes this value to `client.beta.agents.create` for its solo control agent. That agent shares the orchestrator's frontier model and matches the workers' tools, so it can be compared against the two-model team.